**Where to respond when a teammate needs approval**

If a teammate in a Claude Code agent team is waiting for you to approve an action, there are two places to look: the lead session that coordinates the team, and, for a teammate displayed in split-pane mode, that teammate's own pane. Give your answer in whichever place shows the request. These requests are teammate permission prompts, and they arise in agent teams, the experimental Claude Code feature that `CLAUDE_CODE_EXPERIMENTAL_AGENT_TEAMS=1` enables.